Central authorization for MCP connectors in Claude was first offered as a beta. It later left that beta and reached general availability, a change that Anthropic recorded in the Claude changelog. The feature that made this move is called enterprise-managed authorization for connectors, and its purpose is to let admins handle connector authorization centrally for their organization.